AWS Trainium2 is an AI chip from AWS, which Anthropic described on December 3, 2024 as AWS's most advanced. In its announcement that day, Anthropic said it had begun optimizing Claude models to run on Trainium2 as part of its expanded collaboration with AWS. The same announcement added support for model distillation in Amazon Bedrock. Distillation is a technique that transfers knowledge from a larger model to another model, and Anthropic said it would bring the intelligence of larger Claude models to its faster, more cost-effective ones.